**Q: Vendors send us AI terms in all sorts of shapes. What kinds of documents does vendor-ai-review expect to see?**

Four forms are described in the vendor-ai-review skill, part of the ai-governance-legal plugin in Anthropic's anthropics/claude-for-legal repository:

- A standalone AI agreement or AI addendum, which is the most structured form.
- The vendor's universal terms of service with AI provisions embedded, where those provisions are often buried.
- An acceptable use policy, which tells you what you can't do and says nothing about what the vendor can do with your data or outputs.
- A combination of master agreement, DPA (the document governing data protection obligations) and AI addendum, which the skill calls common for serious enterprise AI vendors.